**Protecting the MCP tunnel proxy in Docker Compose**

The proxy of a Claude Enterprise MCP tunnel stack, the service named `mcp-proxy`, routes requests to your MCP servers and performs no authentication of its caller. Whatever process can reach the proxy can therefore reach those servers too. A Docker Compose deployment keeps other processes away from it with three measures:

* Add no `ports` entries to the Compose file.
* Attach no other containers to the Docker network that Compose creates.
* Restrict who can run processes on the host.